**Q: stdio, SSE or HTTP for my plugin's MCP server?**

It depends on what the server is. An MCP server is the plugin component for integrating external services, and Anthropic's create-cowork-plugin skill pairs each server type with a use case. It assigns stdio to local servers, SSE to hosted servers with OAuth, and HTTP to REST APIs. Server type is the first of three MCP questions that the skill has Claude ask in Phase 3 (Design & Clarifying Questions). The other two are which authentication method to use and which tools should be exposed.